An IT administrator, Fatima, is drafting advice for staff after her organization replaced its Claude Code plugin marketplace with another of the same name. Claude Code set aside each person's old plugin options and secrets, and people are asking whether to bring them back.

Her note lays out three choices, two of which use `claude plugin restore-set-aside` (Claude Code v2.1.321 or later). Restoring lets any plugin installed under that `name@marketplace` id read the options and secrets, and this includes a plugin from the replacement marketplace. Staff who don't want that can leave the values set aside, or delete them:

```bash
claude plugin restore-set-aside formatter@my-marketplace --discard
```

She adds a caution for anyone who has already entered new settings. If the id holds a value for an option, restoring can keep that value and drop the set-aside one.